Oluwaseun, a QA engineer, spends much of his day in Claude Code and keeps a text file of command names and earlier entries to copy from. Four shortcuts in the terminal session replace most of that file. Typing `/` at the prompt shows the commands and skills available to him, so he does not have to remember them. Tab provides command completion once he has begun typing. The ↑ key brings up command history, which helps when he wants something he entered before. `Shift+Tab` cycles permission modes, the setting that decides which actions Claude can take in the session without asking first. Tab and `Shift+Tab` look similar but do different jobs: one completes commands and the other changes the mode.